An engineer at a small publishing house sketched separate Python helpers for her chatbot: one to ask a tool server what it offers and another to run a tool. She expected to juggle several connection objects. The Python SDK for the Model Context Protocol (MCP), version 2.4.0 or higher as the client tutorial requires, is simpler than her sketch. `Client`, imported from `mcp`, is the single object a program uses to talk to an MCP server. Listing the server's tools and calling one of them are both methods on that object. In the tutorial's `MCPClient` class it is stored as `self.client`, and listing tools looks like this:

```python
response = await self.client.list_tools()
```

Tool calls go through that same `Client` instance.